**Troubleshooting: a recent turn shows `not_yet_available` in the Compliance API**

*Symptom.* A read of the Compliance API's local session messages endpoint returns a message with empty `content`, a `provenance.type` of `content_unavailable` and a `reason` of `not_yet_available`.

*Cause.* The turn was recorded less than about four hours ago, and storage did not return its content. One possible explanation is that the content has not arrived yet.

*What to do.* Read the session again from its first page, with no `page` parameter:

```bash
curl https://api.anthropic.com/v1/compliance/apps/sessions/local/$LOCAL_SESSION_ID/messages \
    -H 'anthropic-version: 2026-10-21' \
    -H "Authorization: Bearer $ANTHROPIC_COMPLIANCE_API_KEY"
```

Starting over matters because a page cursor saved from an earlier read may not return that turn again. Do not search for the placeholder's `id` either: when the content arrives, its messages can have different `id`s.

*What to expect.* Arrival is not guaranteed. A later read may return the content, or it may return a different reason. A turn that is still missing after about four hours reads `not_captured`.

*If the reason becomes `not_captured`.* This value means that the content was not captured for compliance retrieval. It does not prove that no record was stored. Content that the storage layer's access policies withhold also reads `not_captured`, and it reads `not_yet_available` while the turn is recent. A turn that moves from one reason to the other may therefore be content that never arrived or content that access policies are withholding.